`/status`, `/doctor` and `/feedback` are the Claude Code commands to know when troubleshooting. `/status` shows your account, model, working directory and version. `/doctor` diagnoses install and environment issues. `/feedback`, also available under the alias `/bug`, reports an issue to Anthropic and attaches context from the session to the report.